**Plugin fields that miss a version awaiting its scan**

Watching a plugin's `updated_at` may not reveal that a new version was stored and is waiting for its content scan, since the timestamp might stay as it was. The plugin-level `content_scan` is no help either, because it says nothing about the waiting version. In the Claude Enterprise Plugins API, the answer is to fetch the version object directly, normally the plugin's newest version:

```
GET /v1/organizations/plugins/{plugin_id}/versions/{version}
```